**Q: I'm following the Claude Cookbook tutorial on building a RAG chatbot with Claude and MongoDB. Where does the news data come from, and can I get more of it?**

The tutorial "How to build a RAG system using Claude and MongoDB" (published March 6, 2024) builds its knowledge base from Parquet files of the tech-news-embeddings dataset on Hugging Face. RAG, or retrieval-augmented generation, means Claude answers from retrieved documents. The Python list `parquet_files` has one active URL by default:

```python
parquet_files = [
    "https://huggingface.co/api/datasets/AIatMongoDB/tech-news-embeddings/parquet/default/train/0000.parquet",
    # "https://huggingface.co/api/datasets/AIatMongoDB/tech-news-embeddings/parquet/default/train/0001.parquet",
]
```

The URLs for files 0001 through 0005 sit below it as comments. Uncomment any of them to load more data. Each file holds approximately 45,000 data points.